**How do I set the date range on the Claude API cost report?**

Use two query parameters on `GET /v1/organizations/cost_report`, the legacy endpoint that returns daily cost buckets. `starting_at` is required and takes an RFC 3339 timestamp; you get the time buckets that start on or after it. Each bucket is snapped to the start of the minute, hour or day in UTC. `ending_at` is optional, also RFC 3339, and restricts the response to buckets that end before that moment.

```bash
curl -G https://api.anthropic.com/v1/organizations/cost_report \
    -H 'anthropic-version: 2026-10-21' \
    -H "Authorization: Bearer $ANTHROPIC_API_KEY" \
    -d 'starting_at=2025-08-01T00:00:00Z' \
    -d 'ending_at=2025-08-08T00:00:00Z'
```

Leaving out `ending_at` is allowed, but a request always needs `starting_at`.